**The hours-basis table and the operation record**

The hours-basis table sits on the internal sheet of the `quote-build` skill in Anthropic's Claude for Manufacturing plugin. Hours come from a ladder of sources whose levels are called rungs. Per operation, the table lists the rung, path, cutting-data basis, setup and run hours with their range, every other rung with its variance, the variance drivers, and the toolpath check where the CAM path ran. Any `cost_down_proposals` from the geometry estimate appear here, internal only. An operation record, with fields in `reference/hours-ladder.md`, is kept with the quote.